The program named in `sessionStatusLine`, the Claude Desktop on 3P status line key (since 4.4212.0), receives one JSON line on standard input:

```json
{"session_id": "…", "model": {"id": "…", "display_name": "…"}, "cost": {"total_cost_usd": 1.24}}
```

Fields with no value are left out. `cost` holds only the session's estimated cost in USD, is supplied while `inferenceModelPricingEnabled` is on, and is for display only. A missing `cost` means there is no estimate, not a cost of 0. Do not build a file path from any of these values.